**Seeing what a Zoom S2S OAuth token is allowed to do**

To find out which permissions a Zoom Server-to-Server (S2S) OAuth token carries, a developer can look at the response that delivered the token. A value such as "meeting:read user:read recording:write" comes back with it, naming three scopes (Zoom's API permission strings) separated by spaces. The Zoom plugin's OAuth scopes-architecture guide, a partner-built file in Anthropic's knowledge-work-plugins repository on GitHub, identifies that value as the `scope` field and extracts it by destructuring:

```javascript
const { access_token, scope } = tokenResponse.data;
```